# Code review: an MCP 2026-07-28 server asking for more input

The change under review makes a Model Context Protocol (MCP) server on protocol version 2026-07-28 return an `InputRequiredResult`, the result that signals additional input is needed before the request can be completed. The draft returns this object:

```json
{ "status": "waiting" }
```

**Comment 1: `resultType` is missing.** `InputRequiredResult` inherits `resultType` from `Result`. Clients read it to determine how to parse the result object, and servers implementing 2026-07-28 MUST include it. Use `"input_required"` here.

**Comment 2: the result has neither payload field.** `inputRequests` and `requestState` are each optional, but at least one of them MUST be present.

**Comment 3: `status` is not the problem.** The interface allows arbitrary additional keys, though an extra key does not replace the fields above:

```ts
interface InputRequiredResult {
  _meta?: ResultMetaObject;
  resultType: string;
  inputRequests?: InputRequests;
  requestState?: string;
  [key: string]: unknown;
}
```

**Comment 4: both fields may appear together.** The author asked whether `inputRequests`, the map of server-initiated requests for the client to fulfill, excludes `requestState`. It does not. This valid result combines an elicitation request, a sampling request and a state string:

```json
{
  "resultType": "input_required",
  "inputRequests": {
    "github_login": {
      "method": "elicitation/create",
      "params": {
        "message": "Please provide your GitHub username",
        "requestedSchema": {
          "type": "object",
          "properties": { "name": { "type": "string" } },
          "required": ["name"]
        }
      }
    },
    "capital_of_france": {
      "method": "sampling/createMessage",
      "params": {
        "messages": [
          {
            "role": "user",
            "content": { "type": "text", "text": "What is the capital of France?" }
          }
        ],
        "maxTokens": 100
      }
    }
  },
  "requestState": "eyJsb2NhdGlvbiI6Ik5ldyBZb3JrIn0"
}
```